Fewer tokens are needed when figures are handed to Claude in a structured form than when they are written out in sentences. Someone sending quarterly financials for a generated workbook can therefore supply them as JSON or CSV instead of prose. This tip on token usage appeared on October 15, 2025 in the Claude Cookbook's financial applications notebook, which uses `claude-sonnet-5-5` to create files with Claude Skills.